**SDK method for registering an end customer on the Claude API? Need Python and TypeScript.**

In the Python SDK it's `client.user_profiles.create(...)`. In the TypeScript SDK it's `client.userProfiles.create(...)`. The accessor differs in casing: snake case in Python, camel case in TypeScript.

Both create a user profile, the record used to attribute requests to one end customer. Here is the Python form:

```python
profile = client.user_profiles.create(
    name="Example Corp",
    access_type="passthrough",
    external_user_details={"reference_id": "cust-123"},
)
```

On the Claude API, authenticate with a Developer API key or a token with the `workspace:developer` scope, from a person or service account with the developer role or higher. An Admin API key is the wrong credential here. Creation isn't idempotent, so register each customer once and store the returned ID.